**Restore actions in the Claude Code rewind menu**

The rewind menu, opened with `/rewind`, lists the prompts you sent in the session. After you select one, these restore actions are offered:

* **Restore code and conversation** reverts both to that point.
* **Restore conversation** rewinds to that message and leaves the current code alone.
* **Restore code** reverts file changes and keeps the conversation.

**Never mind** returns to the message list with nothing changed. The two actions that restore code show up only if the selected checkpoint, a restore point for Claude's edits, has tracked file changes to revert.